# `max_tokens` in Message Batches requests

The `max_tokens` parameter must be at least `1` on every request in a Message Batch, the group of Messages requests sent to Claude's Message Batches API. This setting, used for cache pre-warming, returns a validation error inside a batch:

```
max_tokens: 0
```

It is unsupported because an ephemeral cache entry written during batch processing would likely expire before the follow-up request runs.